A 5-minute checklist for preflight checks and debugging is available to anyone integrating the Zoom Meeting SDK into an Android app with the partner-built Zoom plugin for Claude. The plugin's Android skill, `zoom-meeting-sdk-android`, links to the checklist as the only entry beneath its Operations heading, in the `anthropics/knowledge-work-plugins` repository that Anthropic hosts on GitHub. The checklist file is named `RUNBOOK.md`.